Only findings from four detectors, D2, D4, D7 and D13, get a dedicated agent to weigh them; that agent records a `status` and an `adjudication.reason`. Mechanical detectors auto-confirm without one. The review can only remove or reduce, since dismissing or downgrading a finding is permitted and adding a finding is not. This is the Adjudicate stage of the investigation workflow in Anthropic's `fraud-detection` skill, found in the anthropics/healthcare repository.